**We set a spend cap on a Managed Agents session as a precaution, and now we just want the thing to finish with no limit. How do I take the cap off altogether?**

Update the session with `"budget": null`. In the Python SDK for Claude Managed Agents (beta), that is `budget=None`:

```python
unbudgeted_session = client.beta.sessions.update(session.id, budget=None)
print(unbudgeted_session.budget)  # None
```

The cap is gone after this call, and any work that the budget had paused resumes. You can confirm the change from the resulting `session.updated` event, whose `budget` field is `null`. Be sure before you send it, because this session can never receive a new budget afterward. If you may want a ceiling later, raise the existing cap instead.